**Q: I wrote my MCP server in Python. What do I put for the package type, and does it matter which index I upload to?**

Use `"registryType": "pypi"`, and yes, the index matters. For PyPI packages, the MCP Registry (in preview) currently supports only the official PyPI registry at `https://pypi.org`, so another index won't do.

In `server.json`, the file describing your Model Context Protocol (MCP) server, the entry in the `packages` array pairs that type with an `identifier` such as `database-query-mcp`:

```json
{
  "registryType": "pypi",
  "identifier": "database-query-mcp",
  "version": "1.0.0",
  "transport": {
    "type": "stdio"
  }
}
```

In this example, the server's top-level `name` is `io.github.username/database-query-mcp`.